**Q: We do have a person reviewing the AI's outputs, so human oversight is just a yes in the aia-generation template, isn't it?**

It isn't a simple yes or no. The default template of the aia-generation skill, which drafts AI impact assessments in the ai-governance-legal plugin (anthropics/claude-for-legal), offers three ratings for "Human in the loop": Always, Nominally (rubber-stamp risk), or No. The skill's intake notes that a reviewer who rarely changes the output is rubber-stamping. The oversight part also records the override mechanism, any appeals or correction route for affected parties, and a named owner.

The next part, Accuracy and bias, records the error rate as known, estimated or untested, the failure mode (whether errors are surfaced, logged and corrected), and whether bias testing was done, not done or not applicable.